Whether a role may receive a named OAuth scope when tokens are minted for a connector is recorded with the scope action `grant`, the action found on a permission whose resource kind is `connector_scope`. Access to a connector's tool is expressed differently, through the tool-access actions `use` and `always_allow`, which are the values a `connector_tool` permission carries. Claude Enterprise organizations, the only ones with the RBAC Roles API, see these grants in the Claude API's beta List RBAC Role Permissions response.